Every morning, Aisha exports her bike shop's stock levels and pastes them by hand into a JSON file so that her prototype agent has something current to read. The agent began as a project in the `anthropics/agent-sdk-workshop` repository, and its answers go stale as soon as someone sells a tire. Her inventory system already offers an API.

The repository covers this step. Mock JSON data, meaning stand-in files used in place of a live system, can be swapped for a real API call by following the recipe `extend/connect-a-real-api.md`. It is one of the recipes in the `extend/` directory for extending the repo with your own components. Like the others, it introduces no new concepts and applies the patterns from the workshop's guided demo and breakouts. Aisha follows that recipe to replace her hand-updated file with a call to the inventory API.